# Troubleshooting: a Claude Code hook fires when it shouldn't, or never fires

These entries cover hooks (handlers that Claude Code runs on lifecycle events) and the handler-level `if` field, which filters by tool name and arguments.

**The hook stopped running after I added `if`.**
Check the event. The field works only on `PreToolUse`, `PostToolUse`, `PostToolUseFailure`, `PermissionRequest`, `PermissionDenied` and `PreSkillShellCommand`. On another event, such as `Stop`, the hook doesn't run, so remove the field there.

**`Bash(git *)` fired on a line that doesn't begin with `git`.**
That is expected. Every subcommand is checked, including those within backticks and `$()`, so `npm test && git push` and `echo $(git log)` match just as `git push` does. By contrast, `echo $(date)` doesn't match.

**`Bash(git push *)` fired on `echo $(date)`.**
This pattern names more than the command, and such patterns run the hook regardless when `$()`, backticks or `$VAR` appear in the command.

**I edited the settings file and can't tell whether the change took effect.**
The file watcher normally picks up hook changes made directly to settings files while Claude Code is running. Run `/hooks` to browse your configured hooks, grouped by event, and look for the entry.

**My hooks are all silent.**
Search the settings files for `"disableAllHooks": true`. Claude Code uses the value that remains after settings precedence is applied, which lets a project's settings file override your own.

**I disabled hooks, yet some still run.**
Either a project's settings file overrides your value, or those hooks come from managed settings. Managed hooks continue until `disableAllHooks` is also set in the managed settings.